The types for a brewery's plant model are defined, but the model is still empty: none of the actual tanks, sites or tags are in it. The systems integrator on the project needs to fill it. In the Timebase Atlas plugin on the Claude marketplace, that is the work of the map-instances component, which populates a Timebase Atlas domain with instances. Instances are the concrete items, such as equipment, sites and tags, along with the relationships between them. The component adds them by authoring instance maps, which are `.map.json` definitions. For the brewery, the integrator would use map-instances to author maps covering each tank, its site and its tags.